**How much thinking do I remove before retrying a preserved-thinking 400? And is it ever all of it? (Python, Claude Sonnet 5.5)**

Normally you remove a trailing run: the `thinking` block that the Claude API rejected and all thinking after it. Earlier blocks stay, since they still form a contiguous window of the originals.

There is one exception. If the history holds any `role: "system"` messages, or two messages in a row with the same role, strip every thinking block. This Python check tells you which case applies:

```python
def must_strip_all_thinking(messages):
    roles = [m["role"] for m in messages]
    return "system" in roles or any(a == b for a, b in zip(roles, roles[1:]))
```

Save the fact that you stripped, so later Claude Sonnet 5.5 requests in that conversation don't resend the refused blocks.